**Q: So I'm building my own meeting screen for Zoom, with a participant list that updates while people talk. What should drive it?**

Use the Zoom Meeting SDK, which supplies client-side events from the meeting you have joined. According to the "Retrieve Meeting Details and Subscribe to Events" guide in the partner-built Zoom plugin for Claude, the Meeting SDK has very low latency, meeting-specific scope and low setup complexity, and it is best for in-meeting UI and participant views.

For a custom meeting UI, the guide links two plugin skills, `zoom-rest-api` → `zoom-meeting-sdk`, across three steps:

1. Get the meeting details.
2. Join the meeting.
3. Listen to the SDK events.